To put documentation, code samples or other reference materials into the conversation itself, a Model Context Protocol (MCP) server includes the content inside a message of its prompt template. Handing the client a URI to fetch is the job of a resource link, and that form leaves the contents out. In the 2026-07-28 specification, the form that carries the server-managed content in place nests it under a `resource` key:

```json
{"type": "resource", "resource": {"uri": "resource://example", "mimeType": "text/plain", "text": "Resource content"}}
```

Content of this kind is an embedded resource, and its `type` is `resource`.